Guidance that Claude should keep following in Slack can be set once by an admin of Claude Tag (Team and Enterprise plans), and the right field depends on how far it should reach. If only one channel needs it, open that channel's page from the **Channels** tab at `claude.ai/admin-settings/claude-tag` and fill in **Channel instructions**. If every channel needs it, select **Slack** on the same tab and write it under **Slack instructions**.